**Q: Any numbers from a startup that used Intercom's Fin?**

Anthropic's case study on Intercom uses Synthesia, a software company, as its startup example. The figures cover the six months after Synthesia implemented Fin, Intercom's Claude-powered AI agent for customer support. Within that period, according to the case study, Fin resolved over 6,000 conversations and saved over 1,300 hours. It also achieved self-serve support rates as high as 87%. The 87% is a peak figure, while the conversation and hour counts are stated as minimums for the six months.